# Worked example: a user-profile resource template in MCP TypeScript SDK v2

The goal is to let a Model Context Protocol (MCP) client read any user's profile at `example://users/{userId}`. The code comes from the SDK v2 guide of the mcp-builder skill in the anthropics/skills repository. Two helpers belong to the example server rather than the SDK: `apiRequest` calls the upstream API, and `ApiError` is an error class that keeps the HTTP status.

```typescript
server.registerResource(
  "example-user",
  new ResourceTemplate("example://users/{userId}", { list: undefined }),
  { title: "User profile", description: "One Example user by ID", mimeType: "application/json" },
  async (uri, { userId }, ctx) => {
    if (!/^U\d+$/.test(String(userId))) {
      throw new ProtocolError(ProtocolErrorCode.InvalidParams, `User IDs look like U123, got "${userId}"`);
    }
    const user = await apiRequest<unknown>(`users/${userId}`, {}, ctx.mcpReq.signal).catch((error: unknown) => {
      if (error instanceof ApiError && error.status === 404) throw new ResourceNotFoundError(uri.href);
      throw error;
    });
    return { contents: [{ uri: uri.href, mimeType: "application/json", text: JSON.stringify(user) }] };
  }
);
```

**Arguments.** A fixed-URI resource handler receives `(uri, ctx)`. Because this one is registered with a `ResourceTemplate`, the matched variables sit between them as the second argument.

**Listing.** `{ list: undefined }` keeps profiles readable while leaving them out of `resources/list`. To list them, pass a `list` callback that returns `{ resources: [...] }`.

**Errors.** A malformed ID raises `ProtocolError` with `InvalidParams`. `ResourceNotFoundError` is thrown only for an upstream 404, since that status alone means the resource is missing; a 401, a 429 or a timeout is rethrown as it is.

**Variation.** If the template variable named a file instead of a user, the guide says to resolve the path with `realpath` and reject anything outside your root before reading.